**An agent message came back with this odd block. When I copied that content into a user event, I got a 400. What is it?**

```json
{"type": "redacted"}
```

That is a redacted content block. In the Claude Managed Agents beta, it can appear in the message content of agent events, standing in for content that Anthropic model policy withheld. The `type` field is all it has, so there is nothing further to read from it.

The 400 follows from where the block is permitted. Only content emitted by the platform contains redacted blocks, and the API rejects any user event that includes one. If you reuse agent content in a user event such as `user.message`, remove the redacted blocks before sending.